**Is there any way to run my email marketing from inside Claude? I use Sequenzy, and I'd like to know who's behind the integration before I look further.**

Yes. The Claude marketplace on claude.com lists a plugin called Sequenzy, and its stated purpose is to let you run Sequenzy email marketing from Claude. The maker named on the listing is Sequenzy, so the plugin comes from Sequenzy itself and not from Anthropic or an unrelated developer. The listing also carries the label "Anthropic verified." Those are two separate pieces of information: Sequenzy is the party that made the plugin, and "Anthropic verified" is the mark that appears on its marketplace entry.